**Q: How do I decide what kind of color scheme a dataset needs? I see words like sequential and diverging and don't know which applies.**

The data-visualization skill in Anthropic's Data Analyst plugin (anthropics/knowledge-work-plugins) matches the scheme to the type of data:

- **Sequential data** means ordered values. Use a single-hue gradient running from light to dark.
- **Diverging data** has a meaningful center. Use a two-hue gradient with a neutral midpoint.
- **Categorical data** consists of separate groups. Use distinct hues, with a maximum of 6–8 before it gets confusing.

Order counts that run from low to high would be sequential, changes above and below zero would be diverging, and product lines would be categorical.